**Format for country and time zone in web search `user_location`?**

*Claude API web search tool. Can I send "United States" and "Pacific time"?*

Use standard identifiers for both. In `user_location`, the parameter that localizes web search results, `country` takes a two-letter ISO 3166-1 alpha-2 code, so the United States is `US`. If you send a code the API doesn't support, the request is rejected with a 400 error. The `timezone` field takes an IANA time zone ID, for example `America/Los_Angeles`. Keep `type` set to `approximate`, which is the required value.

```json
{
  "type": "web_search_20250305",
  "name": "web_search",
  "user_location": {
    "type": "approximate",
    "country": "US",
    "timezone": "America/Los_Angeles"
  }
}
```